Kenji is writing the `main` function of a Windows bot that should enter a video session, and he is unsure what order the first calls go in.

The Zoom plugin for Claude shows the order in its Zoom Video SDK Windows samples guide, taken from VSDK_SkeletonDemo. There are five steps: create the SDK object, initialize it with the domain `https://zoom.us`, register a delegate, join the session, and run the Windows message loop.

```cpp
// 1. Create SDK
IZoomVideoSDK* sdk = CreateZoomVideoSDKObj();

// 2. Initialize
ZoomVideoSDKInitParams params;
params.domain = L"https://zoom.us";
sdk->initialize(params);

// 3. Add delegate
sdk->addListener(myDelegate);

// 4. Join session
sdk->joinSession(ctx);

// 5. Message loop (CRITICAL)
```

Here `myDelegate` is Kenji's delegate object, and `ctx` is a `ZoomVideoSDKSessionContext` filled in before step 4. The guide says to always register the delegate before joining, which puts `addListener` ahead of `joinSession`.